When a number on a scanned bill is misread, either the demand asks for too little or the adjuster spots the error and the firm's credibility suffers. That risk justifies paying for Claude's vision, the costliest way of reading a page, on scanned bills and checkbox forms. Cheaper methods are tried first, with real text ahead of standard OCR. This three-step reading ladder, applied page by page to case files that often exceed 1,000 pages, is how EvenUp's AI Drafts product takes in records.